# Questions New Teams Ask About Claude API Service Tiers

**What do service tiers do?**
They let an application balance availability, performance and predictable costs. Anthropic marks service tiers as legacy, although their status on the Claude API is stable.

**We never picked a tier. Which one are we on?**
Standard is the default service tier for all Claude API requests, and it suits both piloting and scaling everyday use cases. The API prioritizes standard requests alongside all other requests, with best-effort availability.

**What are the other two?**
Batch is best for asynchronous workflows that can wait or that benefit from being outside your normal capacity. Priority Tier puts requests ahead of all other requests, which helps minimize "server overloaded" errors even during peak times.

**Can we buy Priority Tier for an upcoming launch?**
No. Priority Tier is open only to organizations that already hold a capacity commitment, meaning a contracted number of input and output tokens per minute for a specific model version. Those commitments are no longer available for purchase. A team that needs guaranteed capacity should contact Anthropic sales at https://claude.com/contact-sales.

**Our company signed a commitment earlier. Does it still work?**
Yes. An organization with an existing commitment can continue to use Priority Tier through its contract end date.

**Which models support service tiers?**
Seven models do on the Claude API:

- `claude-fable-5`
- `claude-opus-4-8`
- `claude-opus-4-7`
- `claude-opus-4-6`
- `claude-opus-4-5-20251101`
- `claude-sonnet-4-6`
- `claude-haiku-4-5-20251001`